**`gke.sandboxAPIVersion`**

`gke.sandboxAPIVersion` is a sandbox chart value in self-hosted Claude Managed Agents that must be removed, if you set it, in step 2 of the move to Agent Sandbox `v1beta1` on GKE. It lives in the sandbox values file, `cma-values.yaml`, and every environment's file needs the edit. While the file is open, confirm that any `image.tag` or `image.references` value matches the release that your server runs.